**Effect of turning off `autoModeEnabled`**

`autoModeEnabled`, labeled **Allow Auto mode**, controls whether Claude Desktop on 3P offers Auto mode, the mode in which a safety check reviews Claude's actions and blocks risky ones. Turning it off takes Auto mode out of two places, the Claude tab and the Code tab. The removal isn't immediate: it happens once each user quits and reopens Claude Desktop.